**I assume the technical build was the slow part of Impel's roleplay agent. Right?**

The build was the quicker part. Impel, the automotive AI company in Anthropic's case study, stood up its dealer roleplay agent, a tool that lets reps rehearse conversations with a simulated dealer, in about 3 weeks. Britt DeJohn, Impel's SVP of Operations, said, "Standing it up with Claude was the easy part." More time went to agreement among people: Impel spent 1 to 2 months aligning its go-to-market leaders on the scenarios reps would practice and the rubrics for the sessions. The comparison is about 3 weeks of building with Claude against 1 to 2 months of leadership alignment.